**Worked example: a day in a long Claude Code session on version 2.1.117**

A developer starts Claude Code, Anthropic's terminal coding tool, in a project that pins a model. Yesterday she chose a different one with `/model`. Because 2.1.117 made `/model` selections persist across restarts even when the project pins another model, her choice is still active. Had the model come from a project or managed-settings pin, the startup header would have said so.

She types `/resume` and picks a large session that has gone stale. The command offers to summarize it before re-reading it, a 2.1.117 change that matched the existing `--resume` behavior. Resuming had already become quicker in 2.1.116, by up to 67% on 40MB+ sessions according to Anthropic's changelog.

Wanting vim keys, she opens `/config` and searches "vim". The search has matched option values since 2.1.116, so it finds the Editor mode setting. While Claude is still responding, she opens `/doctor`, which that release also allowed.

Later a `/loop` she started wakes up, shown as "Claude resuming /loop wakeup". She presses Esc, which has cancelled pending wakeups since 2.1.113. One subagent stalls mid-stream, and after 10 minutes it fails with a clear error instead of hanging silently, another 2.1.113 change.

One housekeeping change also applies on her machine. The retention sweep governed by the `cleanupPeriodDays` setting took in three more folders in 2.1.117: `~/.claude/tasks/`, `~/.claude/shell-snapshots/` and `~/.claude/backups/`.